Someone who worked out a plan with Claude last month and wants those details in today's conversation can ask Claude to find them. This works for users on a Pro, Max, Ultra, Team, or Enterprise plan, whether they use Claude on the web, Claude Desktop, or Claude Mobile. An Enterprise organization that uses customer-managed encryption keys is the exception: encryption of the conversation content means earlier chats can't be searched there. The capability that pulls information across sessions in this way is Claude's chat search.